**Q: PayPal reminder fails to send. What is invoice-chase supposed to do then?**

A: It falls back to email and tells you so. According to the invoice-chase skill in Anthropic's small-business plugin, PayPal reminders only work if the customer has an active PayPal account, so a send can fail for a customer who doesn't have one. When PayPal returns a send error, the skill tells Claude to queue a mail draft in its place and report the fallback with this wording: "PayPal send failed for [customer] — queued as [mail app] draft instead." The bracketed parts stand for the customer and the mail app. The skill is explicit that the reminder must not be silently dropped.